A spreadsheet add-in has a sidebar where people ask Claude whatever they like about their data and get free-form answers. The company behind it was cleared by Anthropic to let customers use Claude with safety data in a bucket outside Anthropic, and an engineer is about to connect storage that afternoon.

The clearance is approval to offer Enterprise Frontier Safeguards (EFS), a beta for customer traffic, and it may not stretch to this sidebar. Offerings where end users send open-ended prompts and receive open-ended output are called promptable, and only some approved companies can offer EFS for them.

If the company can't say for certain that it is one of them, the question goes to Anthropic before setup begins. The contact is the company's Anthropic account team or, for a company without one, the Anthropic sales team.